Two questions classify any limit placed on a Claude API task: can the model see it, and does anything enforce it? When the code or the API imposes the limit and the model has no view of it, the limit is called a stop; `max_tokens` is one. When the model is shown a count so that it can pace its work, with no enforcement behind the number, the limit is called a signal; a task budget is one.